**`/context all` as a check for a shared `AGENTS.md` in Claude Code**

`/context all` is the Claude Code command for confirming that a shared `AGENTS.md` setup took effect. Run it in the next session after you add an `@AGENTS.md` import to `CLAUDE.md`, or after you make `CLAUDE.md` a symlink to `AGENTS.md`.

```text
/context all
```

In the output, find **Memory files** and confirm that `CLAUDE.md` appears there. The check is the same for both approaches, and the filename to look for is `CLAUDE.md`.